At month's end, the bookkeeper of a small translation agency must reconcile what the agency spent on the Claude API. She asks the developer for a breakdown in dollars, one line per day, so she can match spikes to client jobs.

The developer can pull this from Get Cost Report, one of the Claude API's beta Organization endpoints:

```
GET /v1/organizations/cost_report
```

This call returns a report of the organization's Claude API costs in USD, aggregated into daily buckets, so each bucket holds one day's spending. That matches the bookkeeper's request for a daily view in US dollars. One caution applies: Anthropic's API reference marks Get Cost Report as Legacy, which the developer should keep in mind when deciding whether to script it into the monthly close.